**Worked example: a developer with a broad allow-rule meets auto mode**

Consider a developer on a Max plan who uses the Claude Code CLI and once added this allow-rule, a setting that lets matching commands run without a prompt:

```
Bash(python:*)
```

The setup is common. Anthropic reported that as of June 2026, 49.5% of active CLI users had manually created a Bash allow-rule. Of active users, 5% allowed any shell command outright and another 43% had interpreter rules like `Bash(python:*)` or `Bash(node:*)`, which are essentially equivalent in practice.

**Step 1: the default.** Anthropic's August 7, 2026 announcement set August 14 as the date from which new sessions on Pro, Max, and Team plans would run in auto mode, where a classifier screens each tool call. Had this developer set a different default, a one-time prompt might ask about switching. With a pinned default, nothing would change.

**Step 2: the rule.** In auto mode, permission rules still fire ahead of the classifier, but this one grants arbitrary code execution. It is set aside, since otherwise Python commands would skip the classifier entirely. The settings file stays as written.

**Step 3: a block.** Suppose the classifier stops one command. Anthropic says Claude in Claude Code then usually either finds a safer route or asks the developer for the go-ahead.

**Step 4: repeated blocks.** If a third consecutive block arrives, or the session's total reaches twenty, Claude Code reverts to manual approvals.

**Step 5: another mode.** As soon as the developer switches out of auto mode, `Bash(python:*)` applies again.